An older Claude workspace behind a music practice coach refuses to be linked to the studio's Google Cloud Storage bucket. The error's `message` says the workspace can't move to your own storage. The workspace is on Legacy Zero Data Retention (ZDR).

Ordinarily, attaching a customer-owned bucket through the Admin API moves a Legacy ZDR workspace to Enterprise Frontier Safeguards (EFS, in beta). When the attach fails with that `message`, the fallback is a new workspace created with the bucket already attached. Send the same `inference_data_privacy` settings, with `safeguards_storage` of type `external` and `human_review` of type `disabled`, in a Create Workspace request. The new workspace uses EFS even if the organization has Legacy ZDR.

On Claude Models on Google Cloud (Anthropic managed), a Legacy ZDR organization should talk to its Anthropic account team before attaching a bucket.